**Late compaction with code or non-English text**

Code and non-English text could make compaction begin too late for Claude Code users on Bedrock, Vertex or Foundry, and for those with telemetry turned off. Version 2.1.353, released on December 18, 2026, corrected the timing in those setups. It also had Claude read any message sent during the compaction immediately afterward. Both fixes were improvements to auto-compact.